**Is there a way to keep Claude Managed Agents configuration in git, or is calling the API the only option?**

Files in version control are the recommended route for most users. Define your agents and environments as files, commit them, and sync them with the CLI command:

```
ant apply
```

The Managed Agents endpoints (in beta) sit underneath that workflow. They are the underlying API that both the CLI and the SDKs drive, so `ant apply` and an SDK call such as `client.beta.agents.create` in Python or TypeScript reach the same API. Direct calls remain available, and a raw HTTP request needs an `anthropic-version` header, an API key and `anthropic-beta: managed-agents-2026-04-01`.